A homework help app gets a mix of questions: some students ask for the capital of a country, while others paste a multi-step geometry problem. The developer wrote a small script that guesses each question's difficulty and decides whether the model should reason before it answers, and the script often guesses wrong.

Claude Haiku 5.5 supports adaptive thinking, in which the model itself determines when to think and how much. That covers the decision the script was trying to make. Adaptive thinking is on by default for Claude Haiku 5.5, so a Claude API request that never mentions thinking already has it, and the app can send questions without the guessing step. The app's response handling should expect that a reply may open with `thinking` blocks, and it should pick out content blocks by their `type` field.